**I assumed my Admin API key would work for listing the service accounts in a workspace, since it's an organization endpoint. Is that wrong?**

Yes, for this endpoint it is. The Claude API's List Service Account Workspace Members endpoint, `GET /v1/organizations/workspaces/{workspace_id}/service_accounts`, does not accept Admin API keys. It needs an OAuth access token that carries the `org:admin` scope.

There are two ways to get such a token. One is to log in from the command line with that scope:

```bash
ant auth login --scope org:admin
```

The other is a workload identity federation (WIF) rule. Whichever route you take, send the resulting token in the `Authorization: Bearer` header in place of the Admin API key.